**Verifying provisioning of the road trip planner**

`claude-lock.json` is the first thing to inspect after provisioning Anthropic's road trip planner quickstart: it should list four resources. The second check retrieves the planner agent with `ant beta:agents retrieve`, using `jq` to pull its ID from the lockfile, and narrows the output to the `multiagent` field. The reviewer agent's ID and version should appear in the planner's roster.

```bash
ant beta:agents retrieve --agent-id "$(jq -r '.resources["./agents/roadtrip-planner.md"].id' claude-lock.json)" --transform multiagent
```